**Inspecting an agent's web search settings in Terraform**

Five values describe how web search is configured for an agent listed through the Anthropic Terraform provider. `enabled` is a Boolean. `allowed_domains` and `blocked_domains` are each a List of String. The policy that governs permission for tool execution is nested in `permission_policy`, and the rough location of the user, which serves to localize search results, is nested in `user_location`. None of the five can be set through the data source, since they are read-only. They make up this block of `anthropic_beta_agents`:

```
items.tools.agent_toolset_20260401.configs.web_search
```